Noor is preparing two machines, a Linux workstation and a MacBook, so that each parallel Claude Code worker appears in a separate pane. She needs to know what to install on each.

Split-pane mode for Claude Code agent teams (experimental, enabled with `CLAUDE_CODE_EXPERIMENTAL_AGENT_TEAMS=1`) requires either tmux or iTerm2 with the `it2` CLI. She sets up whichever one she'll run Claude Code in.

- **tmux**: install it through the system's package manager. This covers her Linux workstation.
- **iTerm2**: install the `it2` CLI, then enable the Python API in **iTerm2 > Settings > General > Magic > Enable Python API**.

Teammates run in-process until she changes the `teammateMode` setting, for example to `"auto"`. If a setup prompt for `it2` appears in iTerm2, selecting **Install it2 now** opens the panes in her iTerm2 window.